**Q: All I have for our group is a plain UUID. Don't I have to convert it to the prefixed id before filtering Claude activity summaries?**

No conversion is needed. The `rbac_group_id` filter on the Claude API's Get Activity Summaries endpoint (`GET /v1/organizations/analytics/summaries`) accepts either form of identifier for an RBAC (role-based access control) group.

One form is the tagged id, which looks like `rbac_group_...` and is the version emitted in responses and by the spend-limits API. The other form is the bare group UUID that you already have. Put whichever one you hold in place of `{id}` in `filter[]=rbac_group_id:{id}`. The endpoint is open to Claude Enterprise organizations using an API key with the `read:analytics` scope.